**Does Anthropic have any training on using Claude for research? I'd like a proper course, and I'm wondering how long it runs and whether I get a certificate.**

Claude Academy offers AI Fluency for Scientists, which is currently in beta. It is a structured program that teaches scientists how to approach their work in an AI-fluent way. The course has 40 lessons and takes about 3 hours in total. As for the certificate, the course has no completion badge. What you come away with is the set of things that you build during the lessons: a workspace where Claude knows your research, an agent that reports on new papers every week, and a five-task benchmark for judging new models.